**I assumed network policy is read-only from Claude's side in the Sprites plugin. Is that accurate?**

That assumption is mistaken, because the tool list includes an update tool as well as a get tool. The Sprites MCP server provides two network policy tools: `policy_network_get` and `policy_network_update`. Their names indicate that one gets the network policy and the other updates it. Both begin with `policy_network_`, with "policy" first. Sprites is the Claude marketplace plugin that lets Claude manage a user's Sprites, each of which the listing defines as a hardware-isolated execution environment for arbitrary code, a persistent Linux computer.